An overnight experiment surprised a ski-rental company. A developer left a Claude Agent SDK test running, and by morning much of the Claude Team plan's monthly API credit was gone, leaving less for the booking assistant that customers use through the Claude API.

The two projects were drawing on one pot. API credits included with Claude Max, Ultra, and Team plans form a single balance, and all usage of the covered products in the linked Claude Console organization comes out of it. Those products are the Claude API, Claude Managed Agents, the Claude Agent SDK, and the playground.

To cap what one project can spend, the developer gives the experiment its own workspace in the Console organization and sets that workspace's spend limit. The experiment still uses the shared balance, but the limit caps its share and leaves the remainder available to the booking assistant.